A paralegal is asked to tidy up after a comment period has ended. She hesitates, because the lawyers may want to look back at the file and she does not want to erase it.

Closing a matter in the regulatory-legal plugin from Anthropic's claude-for-legal repository erases nothing. The matter-workspace skill's `close <slug>` subcommand moves the matter's folder from `matters/<slug>/` to `matters/_archived/<slug>/` and logs the close date in `history.md`, the matter's dated log. It never deletes.

The skill gives its reason: archiving is not deletion, and closed matters remain readable for retention and conflicts purposes. For a matter whose slug, or short name, is `acme-msa-2026`, the paralegal would run:

```
/regulatory-legal:matter-workspace close acme-msa-2026
```

The folder then sits under `_archived/`, readable but no longer active.